Comparing Claude Opus 4.8 with Claude Opus 5 on an identical prompt may not be a like-for-like test. If the Ruby request says nothing about reasoning, Opus 4.8 does no thinking, and neither does Opus 4.7. Claude Opus 5 runs adaptive thinking on that request, as do Claude Opus 5.5, Claude Opus 5.6 and Claude Sonnet 5.6. The difference comes from leaving out the Claude API's `thinking` parameter, which on those four newer models equals sending `thinking: { type: "adaptive" }`.